**I've built up a lot of memory in another assistant. Can KoalaFix pull that export in for me, and if I regret bringing it over, how do I get rid of it?**

KoalaFix, the shared memory connector for software teams, does not fetch memory exports from other services. You can paste an export from another assistant yourself, and it is then saved as a private note. To find it afterwards, search your private memory. Getting rid of it can mean two things. Retiring the note hides it. Erasing the original deletes it, and also deletes any team copies.